Two sister companies make brewing equipment, and each has its own Claude Enterprise organization. A developer wrote one job that hands Claude a new troubleshooting add-on in Slack. It works for the first company, yet it can't add anything for the second, whose organization stores its data outside the US.

The job may be fine. The beta Claude Tag API, open to Claude Enterprise organizations only, doesn't let every organization add plugins to a Claude Tag Bundle, the package that gives Claude tools in Slack channels and workspaces. Those that can't are called organizations with restricted changes, and organizations storing data outside the US are among them.

This also makes removals risky for the second company. An update replaces a Bundle's whole plugin list and drops anything left out, and an organization with restricted changes might be unable to add any removed plugin back through the API.